cubic's automated code review depends on tool use by Claude, and cubic chose Claude Sonnet 4 partly for its ability to work with development tools. Co-founder Paul Sanglé-Ferrière explained in Anthropic's case study: "We give Claude essentially an IDE, just like a human would be reviewing code on their laptop." An IDE is an integrated development environment. He added that Claude has tools that let it navigate through the codebase and find problems.